`status` is an optional string on `RepResult`, the record of one repetition (rep) of an example in the hillclimb state schema (v2) for the claude-api skill's eval reports. It appears only when the rep is not `'ok'`, with `'truncated'` being one example. Whenever `status` is present, the rep's `scores` map is the empty object:

```json
{ "rep": 1, "status": "truncated", "scores": {} }
```

A rep that finished as `'ok'` omits the field.